Months after a payments software company was cleared to use Claude Opus 5.6 without Anthropic retaining its prompts, its application security engineer starts a new project whose requests will be made under the Cyber Verification Program. He plans to copy the earlier clearance into the project notes and move on.

The clearance was eligibility to use Claude Opus 5.6, a Covered Model, under legacy zero data retention (Legacy ZDR). That eligibility might not extend to requests made under the Cyber Verification Program, which has its own rules for Legacy ZDR. The engineer should read the program's rules before assuming that the new traffic is covered. Covered Models require 30-day data retention unless an organization qualifies to use them with zero data retention, so the program's requests need a separate check from the company's other Claude Opus 5.6 usage.